Two nearly identical password reset requests, one filed this month and one next month, ought to be classified the same way by a ticket router that uses Claude. Routing reliability depends on that kind of steadiness. A team can check for it by repeating a test with standardized inputs from time to time and looking for matching classifications at a rate of 95 percent or better. This measurement is called classification consistency.